**Shared Claude artifacts and trust**

A shared Claude artifact is an artifact that another person made and gave you access to, for example by a link or an invitation. Open shared artifacts only when they come from people you trust. The standard to apply to someone else's artifact is the one you'd apply to a file from an unknown sender.